**Q: Our diligence dashboards from Claude for Legal include vendor names and text lifted from the other side's contracts. How is that outside text supposed to be handled in the HTML?**

It has to be HTML-escaped before it lands in the document, on every dashboard, every time. The dashboard template in Anthropic's claude-for-legal repository applies this to every value that came from outside the session: OSS (open-source software) package and license fields from third-party manifests, counterparty contract text, diligence findings, vendor names, matter descriptions, and any string supplied by a user or a VDR (virtual data room). Escaping means converting `&`, `<`, `>`, `"` and `'` into entities. The rule covers table cells, summary lines, chart labels and tooltip text.